**asset-comps: leaving the Research phase**

In the asset-comps skill from Anthropic's anthropics/life-sciences repository, once the user continues past the Research checkpoint, `waypoints/progress.json` is updated with any gaps recorded and:

```
current_phase="synthesis"
```

The user's answer decides, even if gaps remain. On an unattended run, the skill stays in `"research"` only while coverage of Level 1 competitors is under 100% or coverage of Level 2 competitors is under 90%, and the budget allows.